**I'm not really a developer and I have no GitHub repo. I mostly want research and write-ups, maybe a small script here and there. Is a Claude Code project useless for me?**

You can use one without any repository. In Claude Code Projects (public beta on Pro, Max, Ultra, Team, and Enterprise plans), a project is one ongoing conversation where Claude starts a thread for each task. With no repository attached, cloud threads can still research, write documents, and write and run code in their own sandbox. The files they produce are delivered to the project's **Context** tab.

Should a later task call for a repository, any of the project's cloud threads can add one to itself, provided the Claude GitHub App is installed on it and your GitHub account has push access.